**`recalc.py` and LibreOffice configuration**

`recalc.py`, the formula recalculation script that ships with the xlsx skill in the Excel demo agent of anthropics/claude-agent-sdk-demos, configures LibreOffice automatically the first time it runs. LibreOffice is the program that the script uses to recalculate formulas, and it is one of the prerequisites in the agent's setup. The script is located at `.claude/skills/xlsx/recalc.py` inside the `excel-demo/agent` folder.